**Getting only certain kinds of Managed Agents events**

A request for a Managed Agents session's events returns every kind of event unless it is narrowed. An application that cares only about, say, `user.message` events or `agent.tool_use` events can name those kinds in the request, spelling them exactly as the `type` field spells them on returned events. The query parameter for this is `types[]`, an optional array on List Events (`GET /v1/sessions/{session_id}/events`), which is a beta endpoint of the Claude API.